`vaults.archive` and `vaults.verify` are two vault permissions reserved for `roles/claude.user` and `roles/claude.admin` on Claude Models on Google Cloud (Anthropic managed). `vaults.archive` works at two levels, authorizing the archiving of a whole vault or of one credential inside it:

```
POST /v1/vaults/{vault_id}/archive
POST /v1/vaults/{vault_id}/credentials/{credential_id}/archive
```

`vaults.verify` authorizes a check of a stored MCP OAuth credential:

```
POST /v1/vaults/{vault_id}/credentials/{credential_id}/mcp_oauth_validate
```